Homepage requirements for publishing a Linked billing app in the Claude Platform OAuth beta come to three checks. First, the homepage is set, either on the **Appearance** tab in the Claude Console or in the **Prove your domain** step of the checklist on the app's page. Second, it's on a domain of your own, since a hosting service's shared domain doesn't qualify. Third, you can change that domain's DNS records. The third check falls away if your organization has already proven the domain.